Hand-written stream code for the Claude API may assume that every `thinking_delta` event belongs to a block with a text field. That assumption fails under the `thinking-token-count-2026-05-13` beta header, which adds the token estimate `estimated_tokens` to these events. An estimate can follow the `content_block_start` of a block that arrived whole and contains only encrypted data. That block type is `redacted_thinking`, and custom block builders must allow for estimates in it.